Consider a worker that treats every `APIError` as a Claude API problem and ignores anything else. With the Anthropic TypeScript SDK, that logic goes wrong in two ways. Requests that the worker cancels itself, through an `AbortSignal` in the `signal` request option or by calling `abort()` on a stream from `client.messages.stream()`, are counted as API problems, because the resulting `APIUserAbortError` passes the check. Failures inside the SDK, such as a refusal to send a long non-streaming request, are missed, because they arrive as a plain `AnthropicError`, the parent class of `APIError`.